The `description` field of a custom `Tool` in the Claude Messages API is an optional string that says what the tool does. Anthropic's Messages API reference advises making it as detailed as possible, and gives this reason: "The more information that the model has about what the tool is and how to use it, the better it will perform." It also notes that natural language descriptions can reinforce important aspects of the tool's input JSON schema.

```
description: optional string
```